**Spare laptops that fall behind on versions**

A field office manager keeps a dozen loaner laptops ready for seasonal inspectors. Her technician powers them on now and then and opens Claude Desktop, expecting it to refresh itself, but the version never changes. The agency has left automatic updates on, and nobody has signed in on these machines yet.

This is how Claude Desktop 18.35363.0 or later works on a macOS or Windows device that carries the agency's configuration profile, the managed settings that connect the app to Claude for Government. Even where automatic updates stay on, the app doesn't check for updates until the user has signed in to Claude for Government.

If a loaner needs a newer version before an inspector signs in, the administrator has to deploy that version to the device.